**Our nightly cleanup script archives or deletes old sessions. Could it wipe out a workflow that's still in progress?**

It could. Claude Managed Agents (beta) doesn't guarantee a refusal when a session has an open dynamic workflow run. The server might reject the archive or delete with a 400, or it might accept the request and end the run. Have the script skip any session whose runs you still want. The two operations also leave different traces. An accepted archive ends each open run with `result.type: "stopped"`. After an accepted delete, no `workflow_run` event reports that the session's runs ended. To clean up safely, ask the agent to stop its runs or wait for each `workflow_run.status_ended`, then send the request when the session is `idle`.